**Q: We enabled compaction on Claude Haiku 5.5 with default settings, yet some requests still get billed at the long context rate. Is that a bug?**

That's expected. Claude Haiku 5.5 charges long context prices for prompts over 100,000 tokens, while compaction at a token threshold on the Messages API waits until 150,000 tokens by default. A growing conversation passes the pricing line well before it gets summarized. Anthropic measured this in 45-request sessions with a 5,000-token system prompt and 10,000 tokens added per user turn. At the default trigger, 15 of the 45 replies had prompts above 100,000 tokens, and so did all 3 summaries. With a 90,000-token trigger, every prompt in the same test stayed under that mark.